The Pharmacokinetics Summary in Section 6.1 of the clinical-trial-protocol skill (Anthropic's anthropics/healthcare repository) is included for drugs if known and has four parts:

- Absorption: route-specific bioavailability, Tmax (time to peak concentration), food effects
- Distribution: volume of distribution (Vd), protein binding (%), tissue distribution
- Metabolism: CYP450 isoforms, active metabolites, drug-drug interaction potential
- Excretion: elimination half-life (t1/2), renal or hepatic route, impairment considerations

The Pharmacodynamics part, also included if known, covers dose-response relationship, time course of effect, target engagement biomarkers and duration of action.